**Q: I heard files in a Claude project are cached, so once they're uploaded they're basically free forever, right?**

Not free, and not forever. Documents you upload to a Claude project are cached for future use, and when you reference that content again while it's still cached, the cached portions count less against your usage limits than new content does. They still count, only at a reduced level. Caches also expire after a period of inactivity. If you come back to the project after a long break, your first message counts that project content in full again.